Hand-written JSON schemas are unnecessary when Ruby code uses Claude API structured outputs. The Claude Ruby SDK generates the schema from a class definition and transforms it, then hands back a typed object in the response's `parsed_output` attribute. A yes-or-no flag such as `in_stock` is declared with `Anthropic::Boolean`.

```ruby
class Listing < Anthropic::BaseModel
  required :title, String
  required :in_stock, Anthropic::Boolean
end
```

The request refers to it with `output_config: { format: Listing }`. What makes the class usable this way is its parent, `Anthropic::BaseModel`.